An IT administrator at a regional college keeps an inventory of every add-on that staff use with Claude. A department head has asked for the one that links Claude to the college's online course catalog, and the administrator needs to write down exactly what it exposes.

The Coursera connector for Claude, which brings an organization's Coursera catalog into Claude conversations, provides six tools according to its marketplace listing:

- `coursera_roleplay_practice`
- `search_courses`
- `search_videos`
- `search_hands_on_learning`
- `get_course_material`
- `coursera_learning_canvas`

Three names begin with `search_`, two begin with `coursera_`, and one, `get_course_material`, begins with `get_`. The listing gives these tools by name, alongside a general description of the connector as a way to discover learning content and to generate practice scenarios such as professional role plays.